Priya leads a backend team whose repositories live on a GitHub server that her company runs itself, not on github.com. She wants pull requests checked for logic errors before a human reviewer looks at them, and she assumes a hosted reviewer can't work with her server.

Code Review for Claude Code fits. It analyzes GitHub pull requests and posts findings as inline comments on the affected lines, and it supports self-hosted GitHub Enterprise Server (GHES). The catch is the setup: GHES repositories use a separate setup flow, so the steps written for github.com repositories don't apply to her. Priya should follow the guide titled "Claude Code with GitHub Enterprise Server."

Code Review is available on Team and Enterprise plans, and it isn't available for organizations with zero data retention enabled.